**Seeing which journals publish from the preprint pool**

Someone comparing which journals or publishers take up preprints can narrow published preprints by DOI prefix. A request to Claude such as "Track preprints that were published in high-impact journals with DOI prefix 10.1126 (Science)" names the publisher that way. The tool in Claude's bioRxiv connector that performs this prefix-based filtering is `search_publisher_articles`.